Creating another workspace won't keep a contractor away from production resources on Claude Models on Google Cloud (Anthropic managed), since IAM roles granted on a project apply to all of its workspaces. What does keep them away is placing those resources in a different Google Cloud project. Plan for extra setup: a new project comes with its own Anthropic organization, so you go through account setup again there from step 2 (enabling the services) onward.